**Bucket deleted, destination still in the Console. Name for the replacement?**

*Enterprise Frontier Safeguards (EFS), Amazon S3. A workspace had been using it. I figure the identical name would reconnect everything.*

Pick a new name. When you delete a customer-owned bucket that a workspace has used, don't create it again under the same name while its storage destination is listed. You've confirmed that yours is still listed, so the old name is off limits.

Set up a new bucket with a different name instead. To see whether a destination remains, look under **Storage destinations** on the Data retention page of the Claude Console, with **Organization** selected. EFS is a beta feature.